A load-testing product lets an agent drive traffic at a staging site through several scripts. The product needs a red stop button. In the current build the button sends the chat text "please stop", which the agent might not act on.

The event for a firm stop in a Claude Managed Agents session with async tools (beta, header `managed-agents-2026-04-01`) is `user.interrupt`. It ends every open script of the threads that it reaches, and it closes the open calls of those scripts. A message can only ask the agent to end a script, so the button should send the interrupt. The effect is limited to the threads that the interrupt reaches. If the session has subagent threads as well as a primary thread, the developer should confirm which of them the interrupt covers.